**My script builds service account names from repo paths, like `my-org/My.Repo`. Will Claude's WIF endpoints take those as is?**

Not in that form. Names of Workload Identity Federation (WIF) resources, meaning service accounts, federation issuers and federation rules, must match `^[a-z0-9-]+$`. Only lowercase letters, digits and hyphens pass, so the slash, the dot and the capitals in `my-org/My.Repo` all break the pattern. Something like `my-org-my-repo` fits.

Length must be from 1 to 255 characters. Each name also has to be unique within the organization for its resource type, so check that your conversion doesn't collapse two different repositories into the same service account name before you send the Admin API create request.